**Q: Is there a ready-made cost total for a Managed Agents session, or do I have to multiply tokens by prices myself?**

The Claude Managed Agents session object (beta) has one: `usage.list_cost`. It is the cumulative cost of the session across all turns, priced at public list rates. Its type is `BetaMonetaryAmount`, which pairs a string `amount` with a `currency`:

```json
"list_cost": {
  "amount": "2500",
  "currency": "USD"
}
```

Two details matter when you parse it. The `amount` arrives as a string rather than a JSON number. The field is also optional and nullable, and it is absent until cost tracking is available for the session. A missing `list_cost` therefore doesn't mean that the session cost nothing.